**Q: My exports take a while to generate. Can my connector's tool give Claude the link right away, with a five-minute, one-time signed URL?**

Wait until the export exists. A Claude connector tool should list a file in its `downloads` array only after the file is ready to fetch, and the file must not change while its URL is valid.

Five minutes is too short. Keep the URL valid for about an hour, and let it serve more than one `GET` if your storage can. For targets with `"credentials": "omit"`, Claude can fetch a file in parts or resume from where an earlier request stopped. These rules apply to downloads through the experimental MCP File Uploads and Downloads extension, `io.modelcontextprotocol/files`.